**Q: Are there length limits on prose blocks when the `k12-lesson-differentiation` skill produces Word documents?**

A: There are. On the Word path, where a renderer builds the documents block by block from `differentiation.json`, a `paragraph` or `labeled` block is at most 3 sentences. An aside that runs longer than one sentence becomes its own `callout` block, a block type that marks content as a task, a note, a support or the standard. The skill also limits repetition of the academic standard: it is quoted once, in the target-standard callout, drawn from the `shared` block where content is registered a single time. These rules belong to the part of the skill's instructions that is read only on the Word path.